A `while` loop with `sleep 5` re-lists events so that the developer of a grant-application drafting tool can see what her agent is doing. The screen fills with repeats, and new activity is hard to spot.

For watching a Claude Managed Agents session as it runs, the `ant` CLI has a stream command:

```bash
ant beta:sessions:events stream \
  --session-id session_01JZCh78XvmxJjiXVy3oSi7K \
  --format jsonl
```

It writes each event to stdout as the event arrives, which removes the reason for the polling loop. `--session-id` takes the `id` returned by `ant beta:sessions create`. Since the events go to stdout, ordinary shell tools apply, and appending `| tee run.jsonl` keeps a copy while she watches.

`ant beta:sessions:events list` remains the command for reading the conversation back once the agent has replied.